Roughly five times the spend bought no extra score in one of Anthropic's coding measurements. On a SWE-bench Pro subset, whose results cannot be compared with the public leaderboard, $1.19 per solved task came with a 92.3% solve rate and $0.22 came with 92.8%, a difference within run-to-run noise. The costlier run was Claude Fable 5.1 at `high`, and the cheaper one was Claude Opus 5.5 at `medium`, each its default effort. The subset is largely saturated by both.